**Q: I'd love to avoid a situation where every lawyer installs their own mix of Claude add-ons. Is there some central way for IT to decide what's available and set guardrails for the whole firm?**

There is, through admin-managed marketplaces. Anthropic's Claude for legal adoption roadmap explains that plugins, skills, and connectors can be provisioned through these marketplaces rather than installed per user, and that this works in both Claude.ai and Claude Cowork.

Provisioning this way gives IT a single place to control two things: which workflows are available, and which approval steps are required before output moves downstream. Anthropic offers this as its answer to how a firm sets firm-wide policies and guardrails, and it lists admin-managed plugin marketplaces among the controls included in Enterprise plans.